**Q: I figured the fastest way to refactor with Claude Code is to have it rewrite all the old code in one big pass. Good plan?**

The recommended approach is the opposite: refactor with Claude Code in small, testable increments. After a change, you can verify it with a prompt such as "run tests for the refactored code".

Two more habits belong to the same workflow. When backward compatibility is needed, request explicitly that the changes maintain it. Also ask Claude to explain the benefits of the modern approach it proposes. For example, after "suggest how to refactor utils.js to use modern JavaScript features", you can follow up by asking Claude what the modern version gains over the existing code before you apply it.